The presence of `anthropic-priority-*` headers on a Claude API response marks the request as eligible for Priority Tier, the legacy prioritized tier tied to an existing capacity commitment. The signal holds even if the request was over the limit. These headers, `anthropic-priority-input-tokens-reset` among them, are returned for `service_tier="auto"` requests to a model with a commitment. They don't settle which tier handled the call; the response field `usage.service_tier` gives the tier that was assigned.